**Adding a second scaffold in `k12-lesson-differentiation`**

The social studies reference of Anthropic's `k12-lesson-differentiation` skill gives Claude an order of operations for placing supports on a task. A primary scaffold is picked first. A second is added only if it contributes a genuinely different mode. If the second scaffold asks the student to do the same cognitive work as the first, it is dropped. The instruction accompanies the skill's cap of 1–2 embedded scaffolds per task.